**After shipping a new `search_tickets` tool, Claude can't fetch the links it returns. Older tools work. Our web fetch config hasn't changed.**

The unchanged config is the likely reason. Look at the `url_sources` parameter on the Claude API's web fetch tool, which decides whose results can supply fetchable URLs. With an `"only"` filter, a tool added to `tools` later doesn't count as a source. With `"except"`, a later addition does count.

If yours uses `"only"`, list the new tool alongside the existing ones, here an older `lookup_order` tool:

```json
"url_sources": {
  "client_tool_results": {
    "type": "only",
    "tools": [
      { "type": "tool_reference", "name": "lookup_order" },
      { "type": "tool_reference", "name": "search_tickets" }
    ]
  }
}
```

Until then, links seen only in its results return `url_not_in_prior_context`.